No error appears, yet a bakery's order assistant has stopped saving conversations. Its PHP storefront and its Ruby kitchen display each ask "is this object a chat message?" before writing, and since the upgrade the answer is always no.

For Claude API version `2026-10-21`, `MessageParam` is a union with one class for each role: `UserMessageParam`, `AssistantMessageParam`, and `SystemMessageParam`. Instance checks against the union name therefore fail. In the PHP SDK, `instanceof MessageParam` is false, so the code must name the three classes. In Ruby SDK v2, `message.is_a?(Anthropic::MessageParam)` is `false`, but two other forms continue to match: a `when Anthropic::MessageParam` branch and `grep`.

```ruby
# Before
typed = messages.select { _1.is_a?(Anthropic::MessageParam) }

# After
typed = messages.grep(Anthropic::MessageParam)
```